# How to clear an attestation on the Security posture page

An attestation is a value that a member saved on a control on the Security posture page in claude.ai. A member who can attest there can also clear one.

**Know the costs first.** Clearing deletes the attestation's comment, even a comment you cannot see, and the deletion cannot be undone. An attestation still in effect ends. The page does not always let you attest on that control again. If a save was refused with a message about a comment, start with the account team (hidden comment) or a reload (comment not loaded), and do not clear for the second message.

1. Open the control's details and find the attestation's line.
2. Choose **Clear attestation** from the actions menu at the end of the line. Some attestations have a trash-icon button instead of the menu, including an ended attestation on an automatic or information-only control.
3. Read the confirmation, then confirm.

**What the confirmation says**

* If your organization cannot see the comment, the confirmation normally does not mention it.
* If a comment could not be loaded, it normally adds "Clearing also deletes any comment that couldn't be loaded." An accepted risk on an automatic or information-only control says "reason."
* An exception covers an Accepted risk or Failed attestation on an automatic control, with a note that it is not in effect because the control's check passes. Whichever message you got, the confirmation says that any saved comment ("reason" for an accepted risk) will be deleted and that clearing cannot be undone. The sentence about unloaded comments is absent.

The Activity Feed records the clear without indicating that a comment was deleted.